**`plugin.json` display fields in Claude Code 2.1.326**

`plugin.json` is a plugin file whose display fields, when malformed, could cause Claude Code to refuse an enabled plugin. Version 2.1.326 of Anthropic's coding tool changed this. Enabled plugins that had been refused for a malformed display field now load, and their hooks and MCP servers load with them. The changelog carried a warning: "administrators should check the plugins they deploy".